**Q: I've finished the code for my Claude Cookbooks contribution and I'm stuck on the ending. What should a conclusion do?**

According to the cookbook-audit style guide in anthropics/claude-cookbooks, a conclusion should map back to the learning objectives and direct readers to other readings, links or ideas to pursue. Its good example, headed "Recap of what we did in this guide", lists what was covered and then suggests ways to apply the lessons in real projects, such as considering performance characteristics at scale.

The bad example is one line: "We've demonstrated how the Claude Code SDK enables you to build sophisticated multi-agent systems". The guide faults it for putting less emphasis on how readers can apply what they learned to their specific context.